**Dressing a bare chart in a scripted deck**

A title, data labels and the deck's own colors all have to be requested when charting with `pptxgenjs`, since the defaults omit the first two and use a dated palette. The title takes `showTitle` with `title`, labels take `showValue: true` with `dataLabelPosition`, and colors take `chartColors: [...]`. To tone down the frame, set `catAxisLabelColor` and `valAxisLabelColor`, style gridlines with `valGridLine: { color, size }`, use `catGridLine: { style: "none" }`, and set `showLegend: false` when there is one series. The checklist is from Anthropic's `pptx` skill in the anthropics/skills repository.